**Contents of the Protocol Completion Menu**

The Protocol Completion Menu, which the clinical-trial-protocol skill in Anthropic's anthropics/healthcare repository shows after Step 4 completes successfully, summarizes the draft above its options. Four details are filled in from metadata, followed by the draft file and its size in KB:

```
Protocol Details:
  • Study Design: [Design from metadata]
  • Sample Size: [N subjects from metadata]
  • Primary Endpoint: [Endpoint from metadata]
  • Study Duration: [Duration from metadata]

Protocol file: waypoints/02_protocol_draft.md
File size: [Size in KB]
```